The **Edit connection** dialog is where a Claude Tag admin changes the allowed hosts of a federated connection, a link to a system that accepts Claude's short-lived signed token. The dialog opens from the connector's **Access from** table: the admin opens the connection's **⋮** menu and chooses **Edit**. The connector itself is listed on the **Claude's connectors** tab.